**Porting checklist: moving a laptop script into Claude's code execution container**

A Python script that works on a developer's machine meets different conditions when Claude runs it through the Claude API code execution tool, a sandbox for Bash commands and file operations. Check these items first.

- **Interpreter and platform.** The container is Linux-based, runs on x86_64 (AMD64) and provides Python 3.11. It is a secure environment built for running code, with Python as its main focus.
- **Memory and disk.** The working data has to fit in 5 GiB of RAM, and files have to fit in 5 GiB of workspace storage.
- **Parallelism.** The container has 1 CPU.
- **Network calls.** Remove them. Internet access is completely disabled and outbound requests aren't allowed.
- **Install steps.** Remove these too. Without a network, Claude can't download or install packages at runtime, so every third-party import must be a pre-installed library.

Compare the script's imports with what ships in the container:

| Purpose | Pre-installed |
| --- | --- |
| Data science | pandas, numpy, scipy, scikit-learn, statsmodels |
| Plotting | matplotlib, seaborn |
| Math | sympy, mpmath |
| Utilities | tqdm, python-dateutil, pytz, joblib |
| File processing | pyarrow, openpyxl, xlsxwriter, xlrd, pillow, python-pptx, python-docx, pypdf, pdfplumber, pypdfium2, pdf2image, pdfkit, tabula-py, reportlab[pycairo], Img2pdf |

Shell steps can rely on command-line tools such as unzip, unrar, 7zip, bc, rg (ripgrep), fd and sqlite. A script that fetches a dataset from a URL and then fits a regression needs its fetch step moved outside the sandbox, while the fitting step can run there with statsmodels or scikit-learn.